A year after launch, the eval for a parcel-tracking assistant on the Claude API still holds its original cases. Users now hit a bug with split shipments that no case covers, many old cases pass every time, and the judge model's verdicts no longer match what the team would say.

Anthropic's eval health checklist suggests treating an eval as a living suite, one that keeps changing in three ways:

1. New production failure modes become cases. The split-shipment bug gets its own tests.
2. Saturated items are hardened. The cases that always pass are made harder.
3. The judge is re-calibrated when it drifts. The team brings its scoring back in line.

Each symptom in the parcel assistant maps to one of these, so the team schedules all three as recurring work instead of a single cleanup.